**Q: `/list-agents` in Claude Code says my desktop session is `offline`. If I have Claude message it now, does the message just get lost?**

It doesn't get lost. The `/list-agents` command shows the sessions Claude can reach, and `offline` on a row means that session's Remote Control connection has dropped. Remote Control is the connection over which cross-session messages reach a session on another of your machines. A message that Claude sends to an `offline` session still goes through, but delivery is delayed: it arrives only after that session's machine reconnects. You can have Claude send it now, as long as you don't expect your desktop session to see it before the desktop is connected again.